Administrators of third-party (3P) Claude Desktop deployments who want Auto mode off in the Code tab must say so explicitly. One way is `disableAutoMode` with the value `"disable"` in Claude Code's `managed-settings.json`; the other is `autoModeEnabled` set to `false`. Omitting `autoModeEnabled` stopped being enough in v2.9939.2 (2026-09-24), when new Code sessions began starting in Auto mode on models that support it. Cowork offers the mode only when `autoModeEnabled` is `true`, and its sessions still start by asking before each action unless the user last picked "Automatically approve".